A junior developer has seen elaborate AI coding configurations online and worries that he must install dozens of add-ons before he can be productive.

Austin Ray, Staff Software Engineer at Ramp, works with very little. In Office Hours with Boris Cherny he described his setup as iTerm2, "pretty vanilla," with no IDE these days and as many panes as his monitors can handle. His Claude Code configuration is barebones, without a lot of plugins, skills or MCPs, and his CLAUDE.md is pretty simple. He said Boris Cherny's Twitter posts inspired the vanilla setup.

Ray's reason is that he thinks it is the best way to learn the models. On top of that base, he reported a good amount of subagent use and adversarial review.